**Worked example: a hook-driven checking agent**

A developer using the Claude Agent SDK for TypeScript wants an agent that logs every code search, is nudged to keep working until tests have run, and shows up in OpenTelemetry data. Hooks, the handlers that run on session events, cover each need.

*Seeing searches.* On a native build, the first run shows no Grep or Glob calls. Version 0.3.162 made such sessions default to fast embedded `find`/`grep` in Bash, matching the interactive CLI, instead of always registering those two tools. The developer names Grep and Glob in the `tools` option to get them back so hooks can intercept them. Referencing them in `allowedTools` also keeps them registered.

*Continuing the turn.* When the agent tries to stop before testing, the Stop hook's output includes:

```ts
{
  hookSpecificOutput: {
    additionalContext: "The tests have not been run yet. Run them now."
  }
}
```

Version 0.3.163 added `additionalContext` support for Stop and SubagentStop events. The text is non-error feedback, and the turn continues.

*Tracing.* Each hook logs the `prompt_id` from its input payload. That field, added in 0.3.196, correlates hook events with OpenTelemetry prompt-level events.

*Reusing a plugin's hooks.* The team keeps further hooks and skills in a plugin whose MCP connections the host already manages. Setting `skipMcpDiscovery: true` on that plugin in the `plugins` option, accepted from 0.3.172, loads the skills and hooks from the plugin path while the engine leaves `.mcp.json` unread.